**Worked example: a designer's portfolio in four messages to Claude**

Mara, a product designer, wants a portfolio site with an editorial feel.

**Message one.** She uploads her resume and project write-ups. To show her taste, she adds PNG screenshots of portfolios she admires and pastes in a UI code snippet from a layout she likes. Claude reads the images with its vision ability and uses its coding ability to turn them, together with her written description, into a working interface. The reply is a complete HTML artifact, meaning one finished web page, with her professional background, a showcase for each project and styling drawn from her references. She opens it in her browser to check it.

**Message two.** Mara wants her strongest project first and a warmer palette. She says so in plain words, since colors, project order and text can all be changed by asking Claude.

**Message three.** She asks for movement:

```text
Add hover effects on the project cards—maybe a subtle shift or border
change. When I scroll to a section, have the heading fade in slightly.
```

Claude handles this by writing HTML, CSS and JavaScript, the same way it can add other elements that react to a visitor's actions.

**Message four.** Her Infrastructure Monitoring Dashboard project needs depth, so she asks Claude to expand it into a full case study page. She lists what it should cover: the problem, research phase, design process, iterations, challenges and their solutions, and measurable impact, plus sections for wireframes, user feedback and lessons learned.